When project and matter information from Epiq AI appears in Claude, which permissions and controls govern it? The answer given in the Claude marketplace is that they are the same ones Epiq AI has. The wording there is "Ensure data security and governance with the same Epiq AI permissions and controls," and it comes from the listing for the Epiq AI plugin.